**Q: My app has to manage who can get into a Zoom Contact Center inbox, sometimes individual people and sometimes whole queues. What permissions am I looking at?**

User access and queue access use separate OAuth scopes (permission strings). The Zoom plugin for Claude, in `anthropics/knowledge-work-plugins`, gives these in its granular scopes reference.

For users, get an inbox's users with `contact_center:read:inbox_user:admin`, assign access with `contact_center:write:inbox_user:admin`, and unassign it with `contact_center:delete:inbox_user:admin`.

For queues, get the inbox access queues with `contact_center:read:list_inbox_queues:admin`, assign them with `contact_center:write:inbox_queue:admin`, and remove them with `contact_center:delete:inbox_queue:admin`.

The two sets are not quite parallel. All three user scopes share the `inbox_user` resource, but the queue read scope uses `list_inbox_queues` while its write and delete scopes use `inbox_queue`.